A language-tutoring app runs long chats in which the first lesson plan needs careful thought, while later vocabulary checks are routine. Its developer wants Claude to work less hard on those later turns without losing the prompt cache.

Per-message effort fits this need. Effort is the level set in `output_config.effort`, and a `role: "system"` message with empty `content` can change it partway through a conversation. The request's top-level value stays as it was, so the cached prefix still matches.

```json
{"role": "system", "content": [], "output_config": {"effort": "low"}}
```

The feature is in beta for the Messages API, needs the `mid-conversation-output-config-2026-07-01` beta value, and works only on select models. Each platform has its own model list, so the developer should check the model and platform together. Claude Opus 5.6, for instance, is supported on the Claude API but isn't listed for Microsoft Foundry (hosted on Azure).